Omar, a freelance front-end developer, has been hired to wire a bakery franchise's referral program into its site. He wants starter code instead of writing everything from memory, and his client wants pictures of the referral flow to review.

For the code, the GrowSurf plugin for Claude lists three snippet tools: `growsurf_api_library_snippets`, `growsurf_client_snippets` and `growsurf_embeddable_element_snippet`. Their names point to API library code, client code and an embeddable element. For the client's review, the plugin also includes `growsurf_capture_referral_flow_screenshots`. All four appear in the tool list on the plugin's Claude marketplace page, which also says the plugin gives installation guidance for web, iOS, and Android. To use them, Omar adds the plugin to Claude, connects the GrowSurf account, and chooses the bakery's program.